**List Plugin Versions and Get Plugin Version**

List Plugin Versions and Get Plugin Version read a Plugin's versions in the Claude platform's beta organization Plugins API:

```
GET /v1/organizations/plugins/{plugin_id}/versions
GET /v1/organizations/plugins/{plugin_id}/versions/{version}
```

The list endpoint returns the Plugin's versions ordered newest first. The get endpoint returns a single version, which can be either the version with a given ID or the Plugin's newest version.